For App Attest to be usable in a Claude Platform workspace, Anthropic Human Review can't be off there. Anthropic Human Review is the process in which approved reviewers at Anthropic can review what automated safety monitoring finds. Because workspaces that use Enterprise Frontier Safeguards always have that review off, App Attest doesn't work in them.